**Startup checks in self-hosted Claude Managed Agents sandboxes**

Startup checks stop a sandbox pod in self-hosted Claude Managed Agents on Kubernetes from starting if it can connect to an address that ought to be blocked. Two targets are tested under every `egress.mode` (`closed`, `publicInternet` and `gateway`): the cluster's API Service and cloud metadata services. On a failure, the sandbox's `worker` container writes this log message, with an address after it:

```
refusing to start: this pod can still reach
```